**Briefing: why Anthropic reworked the security of its development lifecycle**

*Document.* "How Anthropic secures its AI-native software development lifecycle," by Jason Clinton, Anthropic's Deputy CISO (chief information security officer), dated July 21, 2026. It describes how the Security Engineering team secures the software development lifecycle (SDLC). Clinton intends it to be combined with Anthropic's Zero Trust for Agents framework, and everything in the article uses security design ideas from that framework in its implementation.

*Volume.* Clinton reported that Anthropic's software engineers were shipping, on average, 8x as much code per quarter as they did from 2021 to 2025. Reviews, monitoring and other security processes had to scale at the same pace. Otherwise, he wrote, the result is a formula for bottlenecks, and he cited Amdahl's Law.

*Authorship.* At the time of writing, Claude authored about 80% of the code merged into Anthropic's codebase. Anthropic's internal version of Claude Tag was merging more than half of all code. Human engineers concentrated on directing the work, setting intent and owning final approval.

*Threat model.* Clinton names three specific threats, and says that every control in the article maps to at least one:

1. A compromised or prompt-injected agent introduces a malicious change. Prompt injection means an instruction carried inside untrusted input that the agent reads.
2. Supply-chain and dependency poisoning reaches an agent, which ingests it as trusted input.
3. Familiar classes of application vulnerability arrive at higher volume.

*Consequence.* In Clinton's account the security team has two jobs at once: defending a rapidly expanding surface area, and hardening a lifecycle that has non-deterministic, constantly evolving agents at its center.